The common intake of the `infringement-triage` skill, in the ip-legal plugin of Anthropic's claude-for-legal repository, applies to every mode and asks four things. Posture is whether the user is the potentially senior party or the potentially accused party. Jurisdiction defaults to US federal if unspecified, with a flag if foreign law may apply. Timing asks whether a statute of limitations or laches clock is running. Exhibits covers items such as a screenshot, URL, packaging photo, code excerpt or ex-employee contract. Claude waits for the answer before walking any factors.